# The Update Workspace endpoint in the Claude API

An organization changes the settings of one of its existing Workspaces through the Claude API's Update Workspace endpoint, `POST /v1/organizations/workspaces/{workspace_id}`. The Workspace is identified by `workspace_id`, a string placed in the path. The request may carry an `anthropic-version` header, which is optional, and a successful call returns a `Workspace` object.

The body has six parameters, and none of them is required: `data_residency`, `display_color`, `external_key_id`, `name`, `tags` and `user_profile_id`.

Three of them describe the Workspace to the people who work with it. The `name` is a string of at least 1 and at most 255 characters. The `display_color` is the hex color code that represents the Workspace in the Anthropic Console. It has a maximum length of 7 and has to match the pattern `^#[0-9A-Fa-f]{6}$`, so `#6C5BB9` is valid while a three-digit code such as `#6CB` is not. The `tags` parameter is a map of user-defined key-value pairs in which the values are strings, and it also accepts null. One naming rule applies to tags: a key may not begin with `anthropic`.

The `data_residency` object holds the Workspace's data residency configuration. Inside it, `allowed_inference_geos` states which inference geo values are permitted. That field takes one of two shapes. The first is a list of specific geos drawn from `"global"` and `"us"`, such as `["us"]` or `["global", "us"]`. The second is the plain string `"unrestricted"`, which allows all geos.

The remaining two parameters attach other resources: `external_key_id` names a customer-managed encryption key configuration, and `user_profile_id` names a user profile.